**Is the RBAC group members endpoint beta?**

*Question:* I assumed that listing the members of an RBAC group was a regular, non-beta part of the Claude API. Then I noticed a type with "Beta" in its name. Was I wrong?

*Answer:* Your assumption was off. List RBAC Group Members (`GET /v1/organizations/rbac_groups/{rbac_group_id}/members`) sits among the beta organization endpoints of the Claude API. That matches the type name you saw: each item in the response's `data` array has the type `BetaRBACGroupMember`. So when you describe this call to your team, describe it as a beta endpoint whose returned items are `BetaRBACGroupMember` objects. Keep in mind too that the RBAC Groups API is limited to Claude Enterprise organizations.